Bulk document intake is Step 2 of the `onboarding` skill in Claude for Manufacturing, a plugin in Anthropic's GitHub repository anthropics/claude-plugins-official. In this step the plant is asked up front for the documents it already has, and those documents are read before the rest of the setup interview begins. The questions that follow then take the form "confirm or correct". The skill's stated reasoning is that a plant almost always holds the answers to half the interview already, in documents nobody thought to hand over.